"How will we know whether it worked?" a finance director asks when an operations team at a brokerage requests money for a trial AI agent. The team's proposal says only that the agent should make things more efficient.

Anthropic's financial services guide to building autonomous AI agents treats this as part of the pilot phase, whose purpose is to prove value. It recommends defining clear success metrics and making success both measurable and achievable. The guide offers three examples: 85% accuracy on defined tasks, 50% time savings, and positive user feedback. These figures are illustrations of targets a team might set, introduced with "for instance."

The operations team could rewrite its proposal the same way, naming the tasks the agent will perform and attaching an accuracy target, a time-savings target and a user feedback goal.